**Surely the top of Claude's batch price table is Fable or Mythos?**

It isn't. Claude Fable and Claude Mythos models go no higher than $5 / MTok input and $25 / MTok output in the Message Batches API, where MTok is one million tokens. The highest listed rate is $7.50 / MTok input and $37.50 / MTok output, and it belongs to Claude Opus 4.1 and Claude Opus 4.

Both of those models are retired, with different exceptions. Claude Opus 4.1 is retired except on Claude Models on Google Cloud (Google managed) and Bedrock. Claude Opus 4 is retired except on Claude Models on Google Cloud (Google managed). The "retired" label generally means that a model may still be available on other cloud platforms.